**Expiry of the block on other accounts**

The block set by the Enterprise Admin Console switch **Block other accounts after a member signs in** keeps personal accounts and other organizations' accounts out of Claude Desktop, but it doesn't last forever on an unused device. It ends by itself at the first app start about 30 days after a user last used Claude Desktop on the device while signed in to the organization that set the block.